**Lab notebook: clearing a plugin host's history edits**

Subject: a plugin host calling the Claude API with Opus 5.5. Preserved thinking applies, so edits to already-sent history cost us `thinking` blocks. Tools: `prefix_diff.py`, which prints one attribution line per edit on the first-break pair (the two requests where a conversation first breaks), and the replay probe, which reports breaks over our slice of conversations. Numbers are illustrative.

**Monday.** The host has grown over years, and the typical first-break pair shows three lines. Sorting by break pattern would hide that, so I ranked the lines and opened diffs A, B and C, one per line.

**Tuesday.** A is applied and its line shows MATCH, so it stays. I ran the probe out of curiosity and got the same breaks. That is expected: with B and C still on the pair, the dropped-block count has no way to move. No revert.

**Wednesday.** B altered nothing in the pair diff. Two explanations exist: the slice skipped that path, or I misdiagnosed the cause. It was the second; the corrected diff went to MATCH. Had it been the first, I would have added conversations to the slice and claimed nothing yet.

**Thursday.** C's line cleared, leaving the pair clean. Probe re-run on the identical slice and compared with the last kept state: conversations with a break fell from 70% to 15%, and the first-break turn moved from 3 to 18.

**Friday.** C affects behavior, and the quality eval held steady, so it is kept. A shift would have meant recording it and reverting, since C was not a safety change.